**Q: First time publishing a server to the MCP Registry. What goes in the `mcp-registry-auth` file? My editor also added a newline at the end, and I'm worried that broke it.**

The newline is harmless. For HTTP verification, the official MCP Registry (in preview) trims surrounding whitespace and trailing newlines, and their presence alone does not cause a signature mismatch.

The body served at `/.well-known/mcp-registry-auth` must be the proof record that the `mcp-publisher` login command prints, in at most 4096 bytes:

```text
v=MCPv1; k=...; p=...
```

Here `k=` is the algorithm and `p=` is the public key. Avoid editing or wrapping the public-key data itself. Look at the actual response body too: a path that answers `200 OK` with an HTML error page instead of the proof record fails verification.